So that Claude knows how to use a skill's bundled files, SKILL.md should reference all of them. One way is an "Additional Resources" heading with "Reference Files" from `references/` and "Example Files" from `examples/` listed beneath it. This is part of explaining how Claude should use the skill in practice, one of three questions to answer. The other two cover the purpose, stated in a few sentences, and when to use the skill, which belongs in the frontmatter description with specific triggers. The plugin-dev plugin's skill-development skill poses all three.